A nurse has finished describing a countdown to Claude, and she likes the result. Now she is looking at her iPhone's rows of app icons and cannot work out how to get the countdown to appear among them.

Adding a Claude widget to the Home Screen is a step the user takes after Claude has built it. Anthropic's December 14, 2026 announcement of the beta gives these steps for iPhone:

1. Touch and hold the Home Screen.
2. Tap Edit > Add Widget > Claude.
3. Swipe to Widgets and tap Add Widget.
4. Tap Choose and pick the widget.

At the last step she picks her countdown. Claude's Home Screen widgets require iOS 26.4 or later on iPhone.